**Knowing when a conversation was not fully saved or loaded**

Elif, a graduate student, runs week-long Claude Code sessions on her analysis scripts in VS Code. Unsure whether everything is being stored, she copies important exchanges into a notes file each evening.

Claude Code tells her when something is missing. Version 2.1.332 (November 25, 2026) added a warning in VS Code and in Claude Desktop's Code tab that appears when part of a session couldn't be saved. The warning says how to save it with the `/compact` command, so Elif follows those instructions when it shows.

The same release added a second signal in both places: a notice when a resumed session's earlier messages weren't loaded, as the terminal already showed. The warning concerns saving during a session, while the notice concerns what came back after resuming one.